A small inventor has a triage memo telling him that an attorney must evaluate his dispute before he moves, but he has never hired one. For users whose role is Non-lawyer, the infringement-triage skill in the ip-legal plugin of Anthropic's claude-for-legal repository includes guidance on where to look.

The starting point is the professional regulator's referral service: the state bar in the US, the SRA or Bar Standards Board in England and Wales, the Law Society in Scotland, Northern Ireland, Ireland, Canada and Australia, or the local equivalent elsewhere. Because his dispute involves a patent, one more condition matters: for patents in the US, the attorney must be registered before the USPTO, and other jurisdictions have their own patent office registers to consult. For a trademark matter, the skill notes that INTA maintains a directory of practitioners worldwide.